**Following up with a teammate that has stopped**

A message from Claude is enough to revive a stopped teammate within the same Claude Code session. The teammate returns with whatever conversation was saved for it and treats the incoming message as its next prompt. This applies to in-process teammates of an agent team, the ones you select and view through the agent panel. It describes the current session only; resuming a session after exiting falls under the known limitations of agent teams, which are experimental and enabled with `CLAUDE_CODE_EXPERIMENTAL_AGENT_TEAMS=1`.